Members, roles, settings and organization-level security controls stay with each individual Claude organization even after a company moves identity administration to its parent organization, the company-wide entity spanning Claude Enterprise and Claude Platform. That division is part of how Anthropic's centralized management works; the feature has been available in beta at admin.claude.com since November 5, 2026.